**Our scripts already use the gcloud CLI everywhere. Must I hand-build an HTTP request just to get a token for Claude API federation?**

You can stay with gcloud. As an alternative to calling the Google Cloud metadata server URL, this command prints a Google identity token for Claude API Workload Identity Federation:

```bash
gcloud auth print-identity-token \
  --audiences="https://api.anthropic.com" \
  --include-email
```

Watch the spelling: the flag is the plural `--audiences`, while the metadata URL uses a singular `audience` query parameter. Its value is the audience you register on the Anthropic side. Keep `--include-email` as well, since the federation rule should match on the service account's `email` claim along with `sub`. The printed token is what gets exchanged for a short-lived Claude API access token.